**Q: I'm new to the Claude analytics API. How can I narrow skill usage down, say to two products but only one team?**

Use the `filter[]` query parameter of `GET /v1/organizations/analytics/skills`, which requires a Claude Enterprise plan and a `read:analytics` key. Each entry has the form `dimension:value`. Repeating a dimension means OR, and different dimensions combine with AND:

```http
GET /v1/organizations/analytics/skills?date=2026-03-10&filter[]=product:claude_code&filter[]=product:cowork&filter[]=rbac_group_id:{id}
```

That request returns usage in Claude Code or Cowork, limited to one RBAC (role-based access control) group whose id replaces `{id}`. The supported dimensions are `product`, `rbac_group_id`, `share_status`, `skill_name` and `user_id`. Any other dimension returns a 400, and a request can carry at most 100 filter entries.